Lucía, a data analyst at a bookstore chain, wants a quick script that prints what the store's recommendation agent has noted about one reader, with each file's name above its text.

The agent runs on Claude Managed Agents and keeps its notes in a memory store, a named container of text files that persists between sessions. With the Python SDK, she lists the store using `view="full"` so that content is included, iterates over `page.data`, keeps the entries whose `type` is `"memory"`, and reads `path` and `content`:

```python
page = client.beta.memory_stores.memories.list(
    store.id,
    view="full",
)
for memory in page.data:
    if memory.type == "memory":
        print(f"=== {memory.path} ===")
        print(memory.content)
        print()
```

In the Claude Cookbook shopping example of April 24, 2026, this loop printed `=== /preferences.md ===` followed by the saved Markdown. Memory stores are part of the Managed Agents public beta, and the API may change before general availability.